**`cc-plugin-diff` and the actions it handles**

`cc-plugin-diff` is a mod built into Claude Code. It draws the diff panel that `/diff` opens in fullscreen rendering, and it handles three keybinding actions:

| Action | Default | Effect |
| :- | :- | :- |
| `app:cycleDiffBase` | Ctrl+X B | Cycles the comparison base: this session, uncommitted, then branch |
| `app:diffFileListUp` | Ctrl+Up, Meta+Up | Scrolls the file list up when it overflows |
| `app:diffFileListDown` | Ctrl+Down, Meta+Down | Scrolls the file list down when it overflows |